Yesterday a control showed one result, today it shows another, and nobody touched a setting in between. An end date may have come, or Anthropic may have changed the value that it recommends; these are examples of causes, not a complete list. Developers who compare successive responses from `GET /v1/compliance/organizations/{organization_id}/security_posture`, the Security posture endpoint of the Compliance API, can meet shifts of this kind.